A project coordinator who builds small tools for her agency wants her Claude Code plugin to connect to a hosted cloud service. She expects to write sign-in code and worries about where each teammate's login will go.

According to the `mcp-integration` skill in the plugin-dev plugin (anthropics/claude-plugins-official), she doesn't need to write any. For MCP (Model Context Protocol) servers of the SSE or HTTP type, Claude Code handles OAuth automatically. The server entry needs only a `type` and a `url`:

```json
{
  "type": "sse",
  "url": "https://mcp.example.com/sse"
}
```

Each user authenticates in the browser on first use, and no additional configuration is needed. SSE stands for Server-Sent Events, the type the skill recommends for hosted cloud services.